The description of a `book_room` tool in a coworking-space assistant on Claude Fable 5.1 lists the rooms on offer. When a new room opens, the server regenerates that text, including for conversations already in progress.

Rebuilding a same-name tool's description or schema breaks preserved thinking, the Claude API check that ties each `thinking` block to the system prompt, tools and messages before it. An append-only form exists only under the `inline-tools-2026-09-15` beta, where a `tool_addition` carries the new definition.

Without that beta the developer has two options. The first is to keep the first-sent bytes for the life of the conversation and accept a stale definition, so that ongoing chats still show the old room list. The second is to offer the changed text under a new tool name, such as `book_room_v2`.